Some questions that arise during a Zoom Virtual Agent web embed are routed to neighboring skills in the partner-built Zoom plugin for Claude. Backend workflows that need OAuth or REST go to the oauth and rest-api skills. Contact Center web context comes from the contact-center/web skill. For product-level architecture and drift checks, the destination is the parent virtual-agent skill at `../SKILL.md`. All of these handoffs are declared under Chaining in the `virtual-agent/web` skill, found in Anthropic's knowledge-work-plugins GitHub repository.